Question 8 of the launch-your-agent interview, in Anthropic's Claude Code skill for Claude Managed Agents, asks who uses the agent and where. For a solo founder who is fine with a terminal, the launch scripts plus `ant` or curl are the interface and nothing more is built. A founder with a small team that wants visibility uses the Console (session list and session viewer) and the agent-overview page the skill generates. Where it suits the need, the skill offers a generated interface that Claude Code builds in a follow-up session, as v1 rather than v0.